A Claude Code plugin author can point the manifest's `commands` field at a real directory and forget to fill it. If that directory contains neither `.md` files nor a subdirectory with a `SKILL.md`, the author should either add the missing command files or drop the path from the manifest. Claude Code flags the situation at plugin load time, in the `claude --debug` log only, with this text:

```text
Warning: No commands found in plugin <name> custom directory: <path>. Expected .md files or SKILL.md in subdirectories.
```